**Identifying why Claude Code is retrying a request**

A program following a `claude -p` run with `--output-format stream-json` can report the kind of failure behind a retry. The possible categories are `rate_limit`, `overloaded`, `server_error`, `invalid_request`, `model_not_found`, `max_output_tokens`, `authentication_failed`, `oauth_org_not_allowed`, `cloud_credential_error`, `account_on_hold`, `billing_error` and `unknown`. Claude Code places the category, as a string, in the `error` field of the `system/api_retry` event that precedes the retry.